Using Claude only through a cloud platform isn't enough for a developer who wants people to sign up with their Claude account while adding an MCP connector. That developer has to create a separate organization. What the beta signing in with Claude option calls for is an organization in the Claude Console, on the Claude API, with the developer holding the Admin role in it. This requirement is called the Claude Platform account.